Fast execution is the fifth slash command pattern in the command-development skill of Anthropic's plugin-dev plugin for Claude Code. The only setting in its frontmatter, the YAML block at the top of the command file, is the `model` field, which it sets to `haiku`:

```markdown
---
model: haiku
---

Quick simple task...
```

The skill intends this pattern for simple, repetitive commands.